Paging through RBAC (role-based access control) Groups with the Claude API raises two questions after each response: is anything left, and how is it fetched? The boolean `has_more` answers the first by reporting whether further results lie in the direction that was requested. The second is answered by `next_page`, a string-or-null token that gets passed as `page` on the following call. Both come from `GET /v1/organizations/rbac_groups`, the beta List RBAC Groups endpoint reserved for Claude Enterprise organizations.

```bash
curl "https://api.anthropic.com/v1/organizations/rbac_groups?page=eyJjdXJzb3IiOiAicmJhY19ncm91cF8wMSJ9" \
    -H 'anthropic-version: 2026-10-21' \
    -H "Authorization: Bearer $ANTHROPIC_API_KEY"
```